**Q: No connectors, and I don't feel like typing in figures. Can I hand over a file?**

Yes, through two sibling skills. When every connector is unavailable, the business-pulse skill in Anthropic's small-business plugin normally has Claude ask the owner for a handful of numbers. If the owner would rather not type them, the skill tells Claude to point to `cash-flow-snapshot` and `report-builder`, which run off a file export and both take a CSV. It also tells Claude to say plainly that this route gives a partial picture of the business, not the full one.